**Which slash commands can I use from the Claude Agent SDK? I don't see `/theme` anywhere.**

The SDK can dispatch commands that work without an interactive terminal. To see what your session offers, read the `slash_commands` field of the `system/init` message. It mixes built-in commands, bundled skills, your user-invocable skills, and files from `.claude/commands/`, and looks something like this:

```text
Available commands: ["clear", "compact", "context", "usage", "code-review", "verify", "security-check", ...]
```

`/theme` is missing because it needs an interactive terminal, and `/terminal-setup` is left out for the same reason. Skills with `user-invocable: false` in their frontmatter don't show up either. If your session configures MCP servers, it can also expose MCP prompts as commands.